After a champion changes jobs, the seller needs to know about the company they joined. For a company missing from Common Room, Claude takes the domain from `currentCompany` and matches it in Prospector, using `ProspectorCompany` with `groupWebsite` `eq` that domain and asking for `description`, `employees`, `revenueRange`, `subIndustry`, `technologies` and `location`. For a company Common Room already holds, the check covers owner, segments, customer status and any open opportunity. Both paths are laid out in the watchlist skill of the Common Room plugin.